**About 40 minutes between skill checks while idle**

When no Claude Code session is in use, roughly 40 minutes pass between checks for changed skills. Before October 7, 2026, the gap was 10 minutes. Claude Code 2.1.293 lengthened it on that date. The feature affected was claude.ai skill syncing, and the change as reported applied to periods with no session in use.